# Troubleshooting: the MCP Inspector CLI can't sign in to a server

**Symptom.** A script that runs the MCP Inspector CLI (`mcp-inspector --cli`) against a remote Model Context Protocol server exits non-zero, and OAuth is the suspect.

**Confirm the failure class.** Each exit code maps to a stable class, and the CLI writes a JSON error line to stderr. This script separates authentication (`3`) from an unreachable server (`4`) and prints the error for anything else:

```bash
if out=$(mcp-inspector --cli "$URL" --transport http --method tools/list 2>err.json); then
  echo "$out"
else
  case $? in
    3) echo "needs auth: run the web inspector once to sign in" ;;
    4) echo "server unreachable" ;;
    *) jq .error < err.json ;;
  esac
fi
```

**Trace the flow.** Add `--oauth-debug` to print one `[oauth]` line on stderr per request and response. The trace covers protected-resource and authorization-server metadata, client registration, the authorization URL, and the token request and response. The last step printed is the one that broke. Tokens, codes, PKCE verifiers and client secrets are redacted.

**If no OAuth lines appear,** the stored token may still be valid, and such a run makes no OAuth requests. Add `--relogin`, which deletes this server's stored OAuth state before connecting so that a fresh sign-in is traced. It also revokes the grant when the authorization server advertises a revocation endpoint, unless you add `--no-revoke`.

**Before filing an issue,** you can view the server's catalog entry without connecting:

```bash
mcp-inspector --cli --catalog ~/.mcp-inspector/mcp.json --method servers/show --server my-server
```

The output redacts `env` values, sensitive headers and OAuth client secrets. Credentials inside the server `url` (userinfo or query tokens) or in stdio `args` are not scrubbed, so treat raw URL and `detail` fields as sensitive.